# Decision guide: choosing how the Claude Security GitHub Action reaches its models

The Claude Security Plugin's GitHub Action can authenticate by several methods besides a Claude API key. Each one alters a few workflow lines and leaves the action's other inputs in place.

**If you have an organization admin in the Claude Console,** workload identity federation is available, and the plugin's CI guide recommends it over a key. The admin opens **Settings** → **Workload identity** → **Connect workload**, picks **New provider** → **GitHub Actions** as issuer (**Registered issuer** when the tile already reads **Registered**), and targets a **New account** service account. A standalone workspace with a monthly spend limit, used for this job alone, is recommended over the Default Workspace.

**If you use Amazon Bedrock,** the change has this shape:

```diff
 permissions:
   contents: read
+  id-token: write

+      - uses: aws-actions/configure-aws-credentials@v4
+        # ...

       - uses: anthropics/claude-plugins-official/plugins/claude-security
         with:
-          anthropic_api_key: ${{ secrets.ANTHROPIC_API_KEY }}
+          use_bedrock: "true"
+          # ...
```

**If you use Google Cloud's Agent Platform,** two restrictions apply. The constraint `constraints/vertexai.allowedPartnerModelFeatures` must not allow `web_search` for the project. The service account receives a custom `claudeSecurityPredict` role holding only `aiplatform.endpoints.predict`, because `roles/aiplatform.user` can also run code in the project.

**If you use any cloud provider,** the account must serve Claude Fable 5.2, Claude Sonnet 5 (`default_sonnet_model`) and Claude Opus 4.8 (`default_opus_model`). Fable 5.2 runs the scan unless `model` names another. To start without Fable, copy the value of `default_opus_model` into `model:`.

**If requests pass through a model gateway,** set `default_opus_model` to the gateway's name for Claude Opus 4.8. That model is the fallback in a Fable scan, including for auto mode's classifier, which checks the scan's commands. When the input is missing, the classifier falls back to an Opus model.